Connectors let Claude Cowork work directly with the systems a person already uses, such as Salesforce or Gong for a sales team auditing its renewals. They are set up by navigating to Customize → Connectors in Cowork. The user stays in charge of permissions and access for the tools that get connected.